A veterinary clinic chain is adding a Claude-written visit summary to its appointment system. Its developer has two wishes: permissions and charges should stay inside the company's AWS setup, and the code should be able to use the same API that Anthropic offers directly.

That pair of needs points to Claude Platform on AWS. Anthropic operates it, access is governed by AWS IAM (the AWS permission system), billing goes through AWS Marketplace, and the API surface matches the first-party Claude API, apart from some per-feature exceptions.

Amazon Bedrock is the other way to reach Claude from AWS, and it suits a developer who wants Bedrock's own ecosystem. AWS runs Bedrock, its release schedules vary, and it carries a subset of features. The two offerings coexist, so the clinic's developer chooses by need: AWS-native IAM and billing with full Anthropic API parity means Claude Platform on AWS.